The Claude Security plugin for Claude Code is the deep-scan layer in a defense-in-depth stack, meaning an arrangement where several security tools each cover a different stage of work. Four other parts sit beside it: the security guidance plugin, which works in the session as Claude writes code; Code Review, which reviews pull requests on Team and Enterprise plans; the managed Claude Security product on the Enterprise plan; and the static analysis and dependency scanners that a team already runs in CI. The plugin's own contribution is a multi-agent vulnerability scan of a repository or a diff.